An educational software developer is making a virtual classroom in Unity. He wants his own layout for the video, and he needs the buttons, panels and scenes he has built to stay in step with what happens in the video session.

The `zoom-video-sdk-unity` skill, part of the partner-built Zoom plugin in the anthropics/knowledge-work-plugins repository, addresses both needs. Its description reads:

```yaml
description: |
  Zoom Video SDK for Unity wrapper integrations. Use when building custom Unity-based
  video session experiences and mapping Unity scene/UI state to Video SDK events.
```

His custom classroom falls under the first use, a custom Unity-based video session experience. Keeping his interface in step falls under the second, mapping Unity scene and UI state to Zoom Video SDK events. The skill links further files for this work, including `concepts/lifecycle-workflow.md` and `concepts/architecture.md`.